"It was only a typo," said the developer of a solar-panel quoting assistant on Claude Opus 5.6. She had corrected one sentence in the description of the roof-measurement tool, and conversations already under way began returning 400 errors from the Claude API.

On models with preserved thinking, including Claude Opus 5.6, changing content that precedes Claude's earlier thinking can make it invalid, and `tools` precedes all of it. Adding, changing or removing a tool in that array invalidates the existing thinking, and a single reworded sentence in a description counts as a change. The one exception is a deferred tool.

For the quoting assistant, each running conversation keeps receiving the `tools` of its last successful request, and the corrected description is used in new conversations. To add or remove a tool mid-conversation, the app appends a system message with a `tool_addition` or `tool_removal` block and sends the beta header for that case.